**Managing organization webhook endpoints from Go**

Organization webhook endpoints can be created, fetched, edited, listed and deleted through the API paths under /v1/organizations/webhooks, and an endpoint's signing secret can be regenerated there too. A Go developer using the Anthropic Go SDK gets one method for each of those six operations, named `New`, `Get`, `Update`, `List`, `Delete` and `RegenerateSigningSecret`. They are grouped on a single beta service of the SDK client:

```go
webhooks := client.Beta.Organization.Webhooks
```